**Q: I know Zod 3 well and I'm moving to v2 of the MCP TypeScript SDK. Which schema habits do I have to change?**

SDK v2 uses Zod 4 (`zod ^4.2.0`, imported with `import * as z from "zod/v4"`) and does not support Zod 3. The Node/TypeScript v2 guide in Anthropic's mcp-builder skill lists the Zod 3 APIs that Zod 4 replaced:

- Write `z.strictObject({...})` instead of `.strict()` for an object that rejects unknown arguments.
- Write `z.enum(MyTsEnum)` instead of `z.nativeEnum` for a TypeScript enum.
- Write `z.email()`, `z.url()` and `z.uuid()` instead of `z.string().email()` and similar.